**Advice that arrives with the response and is not kept afterward**

When a stronger model gives an executor model a plan during a `/v1/messages` call, that plan comes back inside the API response. Once the response has been returned, nothing is kept on the server side. This handling describes the advisor tool, a beta feature of Claude Platform that is eligible for zero data retention. The eligibility has a condition attached: restrictions apply to Covered Models, a group that includes Claude Opus 5.6.